Routing an agent's answer back to the right place in Linear does not require a database or a mapping table in Anthropic's claude-quickstarts example. Two values, `linear_session_id` and `linear_org_id`, are stored in the Claude Managed Agents session's `metadata`, and nothing else is kept for routing. That design is why the bridge in the Linear × Claude Managed Agents quickstart is described as stateless.